The testing checklist in "Building a SaaS App with Zoom OAuth Integration", a guide in the partner-built Zoom plugin from Anthropic's knowledge-work-plugins repository, has six items to confirm. They are that the user authorization flow works, tokens are stored encrypted in the database, tokens auto-refresh before expiration, meetings are created successfully via the API, the deauthorization webhook is handled, and refresh token expiration is handled.